`sshHostProgramsPreinstalled` figured in a temporary allowance that Claude Desktop v20.3155.1 (2026-12-24) gave third-party (3P) deployments whose SSH hosts couldn't get Claude Code 2.1.358 yet. In the folder for that setting, Claude Code 2.1.347 or later still worked. Through the organization's own launcher, 2.1.345 or later still worked. An organization's own mirror got no allowance and needed 2.1.358. The arrangement was announced as lasting until an update in January.